**What happens to context edits when a turn resumes?**

*We run context editing on long Claude API agent turns and are adding Resumable Messages. When we resume, are edits worked out afresh, or do the old ones carry over?*

The old ones carry over. Under Resumable Messages (beta, header `resumption-2026-10-08`), a paused response can return a resumption token whose type is `available`. A request that sends such a token repeats the context edits made earlier.

Resuming doesn't by itself trigger a fresh round of editing. The resuming request makes new edits only after a server tool result. If no server tool produces a result in that request, you get the earlier edits again and nothing beyond them.